A contractor inherits a half-finished mobile video calling app and keeps finding places where the examples, the package documentation and the type definitions disagree. She wants a single list of the known traps before she estimates the work.

The partner-built Zoom plugin in the anthropics/knowledge-work-plugins GitHub repository has such a list. Its React Native Video SDK troubleshooting page, titled "Deprecated and Contradictions", records six inconsistencies and risks: naming inconsistency in examples, README duplication and quality issues, a deprecated annotation helper surface, "not supported" notes in the share docs, API surface drift across releases, and a constraint on verifying the quickstart remotely. The page says these were observed from crawled docs and reference pages and from local package analysis. Each of the six comes with a recommended action, so she can turn every item into a check for her estimate.